More prompts or blocks from Auto mode in local Code sessions and Cowork tasks can follow an update to Claude Desktop v4.16336.0 (2026-11-03) in third-party (3P) deployments. The cause lies in Claude Code's `managed-settings.json`. When `"$defaults"` is missing from an `allow` list, the built-in exceptions are replaced by that list. When it is missing from `soft_deny` or `environment`, the entries are added on top of the built-in rules. These three are the `autoMode` lists.